**What do I need to upload for Claude Opus 5.5 to stress-test my financial plan?**

Four kinds of documents make up the required context:

- tax returns
- investment account statements
- Social Security benefit estimates
- a monthly expense breakdown

Upload these along with a description of your situation and what you want to learn from the analysis. Claude Opus 5.5 bases its output on the documents you provide, so these files are what the financial model is built from. Any strategy that comes out of the analysis should be reviewed with a qualified financial professional before you act on it.